**Q: New to Claude Managed Agents here. I know about `max_tokens`. Is that also how I limit what an agent session spends, or is there something else?**

There is a separate control for that, called a session budget. It caps what one Claude Managed Agents session can spend, and it acts as a hard stop. Its amount is given in cents, so "500" means $5. The `max_tokens` parameter does a different job: it caps the length of one response. Use each where it applies, meaning a session budget for the spend of a session and `max_tokens` for the size of a single reply. Behind both, set a workspace spend limit as the final backstop. Avoid lowering `max_tokens` to save money, because the model can't see that cap, and turns it cuts off are discarded and still billed.